An editor at a travel magazine reuses the same article brief for every assignment. She wants an assistant that can make a fresh copy of the brief, fill it in, adjust it later, and both read and leave feedback on drafts, the way her staff already do in their shared Notion workspace.

The Notion connector in the Claude marketplace lists tools for each of these jobs. For creating and changing pages it has notion-create-pages, notion-update-page and notion-duplicate-page. For comments it has two tools, notion-create-comment and notion-get-comments. Going by the names, duplicating suits her reusable brief, updating suits later revisions, and the comment pair covers reading and adding feedback. The listing describes the connector as able to create and update pages and save work back to Notion.